# Checklist: missing or overwritten data in Anthropic PHP SDK calls

Work through these checks when a Claude API call made with the Anthropic PHP SDK returns less than expected or sends something other than what you wrote.

**1. Did you stop at the first page?** Claude API list methods return paginated results. A script like this one, using the `beta` namespace, prints only the IDs on the page already fetched:

```php
$page = $client->beta->messages->batches->list(limit: 20);

foreach ($page->getItems() as $item) {
    echo $item->id, PHP_EOL;
}
```

Manual page requests aren't needed to fix it, because each list response comes with auto-paginating iteration. Switch the loop to `$page->pagingEachItem()`, which starts with the current page and issues further network requests for every page that follows.

**2. Did an extra body value overwrite a documented one?** `extraBodyParams`, an option of `Anthropic\RequestOptions::with()`, adds fields to the request body. When one of its keys equals a documented parameter, the extra value stands in for that parameter entirely, nested values included. Supplying a fragment of a nested structure discards the rest of what you passed through the named argument.

**3. Are the extra keys spelled as the API spells them?** In `extraQueryParams`, `extraBodyParams` and `extraHeaders`, write `max_tokens`, not the PHP argument name `maxTokens`.

**4. Is a query parameter set twice?** Choose between the documented parameter and `extraQueryParams`, and set it in that one location.

**5. How many requests actually went out?** If your application registers an OpenTelemetry tracer provider, the SDK records a span for every request sent, which shows whether later pages were fetched.